Referencing a file by path is the way to bring large files into a Claude Code conversation without running into `Request too large`. That error fires when the raw request body exceeds the API's 32MB limit, and large pasted content is a usual cause. If you give Claude the path instead of pasting the file's contents, Claude can read the file in chunks.